**Running Claude Code without any CLAUDE.md memory**

To start Claude Code with no CLAUDE.md memory files in context, you can turn off their loading altogether. This covers every kind of memory file, including project files, user files and the auto memory files. The environment variable responsible is `CLAUDE_CODE_DISABLE_CLAUDE_MDS`, and the value that activates it is `1`. In Windows PowerShell, assign it before launching `claude`:

```powershell
$env:CLAUDE_CODE_DISABLE_CLAUDE_MDS = "1"
claude
```